**Two repairs for the `tool_choice` 400**

*Chatty asker:* Hi all! I understand the problem now: `tool_choice` names my inventory tool, that tool is callable only from code, and the Claude API answers with a 400 `invalid_request_error`. Which side do I change, the tool or the request?

*Answer:* Either side works. To keep naming the tool in `tool_choice`, add `"direct"` to its `allowed_callers`:

```json
"allowed_callers": ["direct", "code_execution_20260120"]
```

To keep it code-only, take it out of `tool_choice` and let Claude call it from code. Be aware that the first repair doesn't force a call from code, since `tool_choice` can't force programmatic calling of a particular tool. Both assume programmatic tool calling is set up with the code execution tool at `code_execution_20260120` or later.